"We only want ZDR, so which form do we fill in?" A Claude Platform vendor whose customers apply to Anthropic for zero data retention (ZDR) can answer that needing ZDR alone doesn't change the paperwork. The customer starts from the vendor's enrollment link, which leads to the Verification Portal (https://portal.anthropic.com), and fills in the form listed under **Programs**: the Enterprise Frontier Safeguards application.